**Organization settings > Connectors** is where an Owner on a Claude Team or Enterprise plan removes connectors that were added with the **Claude Science: Life sciences** plugin set. A connector lets Claude use an outside service. This step is separate from switching features off, because those connectors stay available to members after an Owner turns off **Life sciences** or all of Claude Science.